Podcasters get loud when an episode fails to publish on release morning. At a podcast hosting company, those messages need to reach the publishing team, but the ticket router, which calls `claude-haiku-5-5` through the Claude API, sometimes files them under general feedback. The developer's stopgap strips exclamation marks and capital letters before sending the text.

The symptom matches a known edge case in Claude ticket routing: when customers express dissatisfaction, Claude might prioritize addressing the emotion over solving the underlying problem. The fix belongs in the prompt, which should give directions on when customer sentiment takes priority and when it does not. The hosting company could state that tone never changes the category of a publishing failure, and separately name any situation in which it does want sentiment to decide the route.